Carlos administers two Claude organizations. One turned on HIPAA early, and the other plans to enable it for the first time in mid-December 2026. He wants to know whether staff phones will behave the same in both.

They won't, because the starting value of the Mobile app restriction setting depends on the date. The usual default is No restriction. An organization enabling HIPAA for the first time starting December 2, 2026 begins with Block all mobile apps, so users' phones may hide the organization and later remove its saved copy. An organization that enabled HIPAA before December 2, 2026 starts with No restriction, and applying the HIPAA configuration later leaves the setting unchanged. Carlos should warn the second organization's staff, since users get no advance notice.